**Token totals for requests traced only by the SDK**

Some Claude Messages API requests have OpenTelemetry spans from the Anthropic SDK but none from the API. Those are the only requests whose tokens should be counted from SDK spans. Start with `gen_ai.usage.input_tokens` and `gen_ai.usage.output_tokens`; when the API has compacted the context, include `anthropic.usage.compaction.input_tokens` and `anthropic.usage.compaction.output_tokens` too. All four values come from one span: `anthropic.messages.create` with the kind `CLIENT`.